**Where to delete an old Claude Enterprise Admin API key**

Once integrations run on replacement keys, the old Admin API keys of a Claude Enterprise organization can be deleted in either of two places. One is https://admin.claude.com/api-keys, the API keys page of admin.claude.com. The other is in claude.ai: open **Organization settings**, choose **API**, and find the **Keys** section. That second route leads to https://claude.ai/admin-settings/api-access, known as the API settings page.